An administrator, Graça, looks after a Claude API account that her logistics company opened well before August 31, 2026. Her team's agents run on Claude Sonnet 5.5, and she wants to learn whether any of them resends Claude's earlier reasoning after rewriting the history. Her current plan is a script that compares saved conversations.

Prefix binding, available to her as a beta opt-in, does that check on the API side. Claude Sonnet 5.5 ties each thinking block to its conversation prefix: the system prompt, the `tools` array and earlier messages. Accounts created on or after August 31, 2026 get a 400 on a mismatch by default. An older account opts in with two things:

1. The beta header `thinking-binding-controls-2026-08-01`. In the Python SDK, call `client.beta.messages.create` with `betas=["thinking-binding-controls-2026-08-01"]`.
2. `thinking.block_binding.prefix_mismatch_behavior` set to `"error"`, which rejects the request, or `"drop_block"`, which drops the stale block and reports it in `input_transformations`.